Halfway through testing an invoice-lookup tool on her Python MCP server, Lena has filled in the form in her browser and is hunting for the "Run Tool" button that her course notes mention. Nothing on the page has that name.

The button was renamed between versions of the MCP Inspector, the browser-based testing interface that comes with the Python MCP SDK. Version 1 labeled it "Run Tool". Version 2, which `mcp dev mcp_server.py` now starts, calls it "Execute Tool".

Lena should click "Execute Tool". The inspector then executes her invoice tool with the inputs she entered and shows the results, including the success status and any returned data. Wherever her notes, or screenshots of version 1, say "Run Tool", she can read it as "Execute Tool" in version 2.